**My Ruby habit is to write JSON-style string keys like `"role" => "user"` for API payloads. Is that how a message to Claude is written in the Anthropic gem?**

The Claude API quickstart for the Anthropic Ruby SDK writes each message as a hash with the symbol keys `role:` and `content:`. Build a client with `Anthropic::Client.new`, then call `client.messages.create` with the model, a token limit and the array of messages:

```ruby
require "anthropic"

client = Anthropic::Client.new

message = client.messages.create(
  model: Anthropic::Model::CLAUDE_OPUS_5_6,
  max_tokens: 1000,
  messages: [
    { role: "user", content: "Suggest three names for a bakery." }
  ]
)
```

That is a single-turn request: one user message goes to Claude Opus 5.6, and the reply comes back in `message`. The client takes no arguments here, because the SDK picks up `ANTHROPIC_API_KEY` or your `ant auth login` sign-in automatically.